**Can one `ant apply` file point at another one, and will this work in CI?**

Yes on both counts. `ant apply` is the Anthropic CLI command for keeping agents, environments, skills, memory stores, vaults and deployments as version-controlled files. Those files can refer to one another by path, and the command has a CI setup.

Two more traits matter when you arrange the repository. The file layout is defined per resource kind, so follow the layout for the kind of resource that each file describes. The kind of a file is inferred by `ant apply`.